**Keeping code blocks and headings while dropping bullets and bold**

*For technical reports from Claude I want code formatting and simple headings, with prose everywhere else. How do I get that level of control?*

Spell out each preference in a detailed prompt, wrapped in a descriptive tag. A condensed version:

````text
<avoid_excessive_markdown_and_bullet_points>
For long-form content, write in clear, flowing prose using complete paragraphs.
Reserve markdown primarily for `inline code`, code blocks (```...```), and simple
headings (## and ###). Avoid using **bold** and *italics*.

Do not use ordered or unordered lists unless the items are truly discrete and a list
is the best option, or the user explicitly requests a list or ranking.
</avoid_excessive_markdown_and_bullet_points>
````

Depending on the model, rules this strict can suppress structure the content needs. Claude Fable 5.1 already formats sparingly, so remove or shorten the prompt there. Claude Sonnet 5.6 follows formatting instructions very closely, so delete the list rules if you want lists.